**`Stream` video functions**

`Stream`, the main media interface of the Zoom Video SDK for Web, is returned by `getMediaStream()` on the `VideoClient` singleton. Among the video functions that the Zoom plugin's "Singleton Hierarchy: Navigation Guide" lists for it are camera controls, display effects, a screenshot call that returns `Promise<Blob>`, and five capability checks.

```
startVideo(options?), stopVideo(), switchCamera(cameraId)
getCameraList()                   → MediaDevice[]
getActiveCamera()                 → string
updateVirtualBackgroundImage(img), mirrorVideo(enable), spotlightVideo(userId)
screenshotVideo(userId?)          → Promise<Blob>
isSupportHDVideo()                → boolean
isSupportMultipleVideos()         → boolean
isSupportVirtualBackground()      → boolean
getVideoMaxQuality()              → VideoQuality
getMaxRenderableVideos()          → number
```